**Q: I pay for Max, but claude.ai/code/projects/browse gives me "Page not found". Is my plan too low for Claude Code Projects?**

Your plan qualifies. Creating a Claude Code project takes a Pro, Max, Ultra, or Team plan, or an Enterprise seat of any type except **Lite**. Projects are in public beta, however, and an eligible plan doesn't guarantee access. On Pro, Max, and Ultra, seeing "Page not found" at claude.ai/code/projects/browse means Anthropic might not have turned Projects on for your account. When the feature is on for you, opening that page in a browser shows a **New project** or **New** button.